**I'm advising on the sale of a company and need a list of who might buy it. Does Anthropic's financial-services repo have anything for that?**

Yes. The Investment Banking plugin in Anthropic's GitHub repository anthropics/financial-services includes a command called `/buyer-list`. Its stated purpose is to "Build a buyer universe for a sell-side process." A buyer universe is the set of potential acquirers for a target company, and a sell-side process is one run on behalf of the seller. The command covers two kinds of potential acquirers, strategic and financial, so it is not limited to one type of buyer. The plugin's README lists it as `/buyer-list [company]` and describes the result as a "Strategic and financial buyer universe."